**Agents that reference plugin settings**

According to the `plugin-settings` skill in Anthropic's plugin-dev toolkit, a Claude Code plugin agent can reference settings in its instructions. The agent is told to check for the plugin's `.local.md` file and, if it is present, to parse the YAML frontmatter and adapt its behavior to fields such as `enabled` and `mode`.

```markdown
---
name: configured-agent
description: Agent that adapts to project settings
---

Check for plugin settings at `.claude/my-plugin.local.md`.
If present, parse YAML frontmatter and adapt behavior according to:
- enabled: Whether plugin is active
- mode: Processing mode (strict, standard, lenient)
- Additional configuration fields
```